**When, whose and where: context in a Claude Code Usage Report row**

Every row from the Claude API's beta endpoint `GET /v1/organizations/usage_report/claude_code` states which day it covers, which organization it belongs to, and what environment Claude Code ran in. The day arrives as a full RFC 3339 timestamp at midnight UTC, such as `2025-08-08T00:00:00Z`, in the `date` field. The ID of the owning organization is in `organization_id`. The terminal or environment, for example `iTerm.app`, is recorded in `terminal_type`.